How healthy is this one opportunity, and what are its risks, qualification gaps and next actions? `deal-review` answers that. What still stands between a deal and its next stage or its close, and who owns each item by what date? That is `deal-advance-gap`. Which deals have gone quiet, slipped their close dates, changed champions or drawn competitor mentions? `deal-signals` flags them. What happens to the seller's number if a deal slips, shrinks or is lost? `deal-slip-scenario` models it. The four are deal-analysis skills in Anthropic's Sales plugin.